# How to Report Misconduct in the claude-code-action Community

These steps follow the Code of Conduct of anthropics/claude-code-action, Anthropic's GitHub repository for Claude Code Action.

**1. Check where the behavior happened.** The code applies in all community spaces. It also reaches public spaces when someone is officially representing the community there. Using an official e-mail address counts as representing it, as does posting via an official social media account or acting as an appointed representative at an online or offline event.

**2. Compare it with the examples of unacceptable behavior.** The code gives five:

- sexualized language or imagery, and sexual attention or advances of any kind
- trolling, insulting or derogatory comments, and personal or political attacks
- public or private harassment
- publishing someone else's private information, such as a physical or email address, without explicit permission
- other conduct that could reasonably be considered inappropriate in a professional setting

**3. Write to the enforcement address.** Abusive, harassing or otherwise unacceptable behavior may be reported to the community leaders responsible for enforcement at claude-code-action-coc@anthropic.com.

**4. Know what the code promises next.** It states that all complaints will be reviewed and investigated promptly and fairly. Every community leader is obligated to respect the privacy and security of the reporter.

**5. Understand what leaders can do.** Clarifying and enforcing the standards is their responsibility, and they will take appropriate and fair corrective action against behavior they deem inappropriate, threatening, offensive or harmful. Comments, commits, code, wiki edits, issues and other contributions not aligned with the code can be removed, edited or rejected by them. Reasons for moderation decisions will be communicated when appropriate.